Managed Agents offers parallel tool use, in which Claude requests multiple tools within one response, as a beta for all models. It is listed on three platforms: the Claude API, Claude Platform on AWS, and Claude Models on Google Cloud (Anthropic managed). Four other platforms list the feature under the Messages API only: Amazon Bedrock, Amazon Bedrock (bedrock-runtime), Claude Models on Google Cloud (Google managed), and Microsoft Foundry.